A stock check written in Python can be served to an agent from a self-hosted sandbox in Claude Managed Agents (beta). Decorate the async function with `@beta_async_tool`, authenticate `AsyncAnthropic` by passing the environment key as `auth_token`, create `/workspace` beforehand, and declare a `custom` tool named `check_stock` on the agent.

```python
import asyncio
import os
from anthropic import AsyncAnthropic, beta_async_tool
from anthropic.lib.environments import EnvironmentWorker
from anthropic.lib.tools.agent_toolset import beta_agent_toolset_20260401


@beta_async_tool
async def check_stock(sku: str) -> str:
    """Check the stock level of an item by SKU."""
    return f"SKU {sku}: in stock"


async def main() -> None:
    environment_key = os.environ["ANTHROPIC_ENVIRONMENT_KEY"]
    environment_id = os.environ["ANTHROPIC_ENVIRONMENT_ID"]
    async with AsyncAnthropic(auth_token=environment_key) as client:
        await EnvironmentWorker(
            client,
            environment_id=environment_id,
            environment_key=environment_key,
            workdir="/workspace",
            tools=lambda env: [*beta_agent_toolset_20260401(env), check_stock],
        ).run()


asyncio.run(main())
```

The object that runs the function alongside the built-in toolset is `EnvironmentWorker`, from `anthropic.lib.environments`.